On her first day with a new Claude add-on, an analyst named Priya isn't sure how to phrase requests or how specific to be. She would like a few worked samples to adapt.

The marketplace listing for the Private Equity plugin for Claude gives example prompts for four uses:

- Deal Sourcing: "Source acquisition targets in the healthcare IT space with $20-50M revenue"
- IC Memo: "Draft an investment committee memo for our Series C investment in Acme Corp"
- Due Diligence: "Generate a due diligence checklist for a mid-market manufacturing acquisition"
- Portfolio Monitoring: "Build a quarterly portfolio monitoring dashboard for our Fund III companies"

IC stands for investment committee. Each prompt is one sentence that names the deliverable and its scope: a sector and revenue range, a company and round, a type of acquisition, or a fund. Priya can swap in her own sector, company or fund.